**Agency-operated aliases break Claude for Government sign-in**

Pointing Claude Desktop at an alias run by your agency, in place of the Claude for Government host your agency was given, makes sign-in fail the moment a user picks **Sign in with your organization**. Replace the alias in the `bootstrapUrl` key with the provided host, unchanged, then push the profile again and have users quit the app fully and relaunch it. You can recognize this fault by the text **This server isn't set up for sign-in**, which may appear on the sign-in screen, and by a `main.log` line stating that an address "must be same-origin" as the configured host.